**More data can't hurt, right? I figured Claude would ignore whatever it doesn't need in my tool's output.**

Extra data has a cost. Bloated responses from a custom tool in Claude Managed Agents (beta) waste context and make it harder for Claude to extract what matters. Design each response to carry only high-signal information.

Two habits get you there. First, include only the fields Claude needs to determine its next step. A tool that looks up a support article might return the title, status and slug, and drop the rest. Second, identify things with semantic, stable identifiers such as slugs or UUIDs rather than opaque internal references. Your code runs the tool and returns the result to the session, so you can trim it before sending.